# Fact-check: an internal wiki entry on Claude Opus 5.5

An editor went through five sentences in the draft.

**"Claude Opus 5.5 has been retired."** Incorrect. The model is legacy but available, with the status "Active (legacy)". It came out on September 22, 2026, and won't retire sooner than September 22, 2027. The entry should suggest that teams consider migrating to Claude Opus 5.6, the current Opus model.

**"Claude Opus 5.6 has a higher base price and a larger window."** Incorrect. The lineup comparison gives both versions $4 input and $20 output per million tokens, 1M tokens of context, 128K of output, always-on adaptive thinking and `medium` default effort. They part only on knowledge cutoff: October 2026 for Claude Opus 5.6, June 2026 for Claude Opus 5.5.

**"Claude Opus 5.5 reads images."** Correct, with one addition. It takes text and images as input and produces text.

**"Adaptive thinking is the new name for extended thinking."** Incorrect. Extended thinking is the manual `budget_tokens` mode on earlier models. In adaptive thinking the model determines the amount, steered by the effort parameter. Claude Fable 5.2, Opus 5.6, Opus 5.5 and Sonnet 5.6 list it as "Adaptive (always on)", while Claude Haiku 5.5 lists only "Adaptive".

**"Every current model knows more recent events than Claude Opus 5.5."** Incorrect. The reliable knowledge cutoff marks the date through which knowledge is most extensive and reliable. For Claude Opus 5.5 it is June 2026, the same month as its training data cutoff. Claude Fable 5.2 and Claude Haiku 5.5 share June 2026. Claude Sonnet 5.6 and Claude Opus 5.6 reach October 2026.